Constantly copying code between Claude Desktop and an integrated development environment frustrated David Soria Parra. He saw it as a classic M×N problem, where multiple applications each need multiple integrations, and he proposed to Justin Spahr-Summers that they build a protocol to address it. The two of them went on to create that protocol at Anthropic, and it is known as the Model Context Protocol, or MCP.